**My event handler branches on the evaluated permission of each custom tool call. What do I have to configure so that Claude Managed Agents on Amazon Bedrock actually sends it?**

Give at least one of your custom tools a `permission_policy`. In the Amazon Bedrock beta of Claude Managed Agents, `agent.custom_tool_use` events have no `evaluated_permission` field if none of the custom tools has a policy set, so your handler would find nothing to branch on.

Field names vary by SDK language. The policy is `permissionPolicy` in Java and PHP and `PermissionPolicy` in C# and Go. The event field is `evaluatedPermission` in Java and PHP and `EvaluatedPermission` in C# and Go.